**Q: My understanding is that the claude-tag-data-viz graphing skill wants the numbers printed on the bars when a chart is small, even if it already has an axis and gridlines. Do I have that right?**

You do. The graphing skill in the claude-tag-data-viz plugin advises labeling bars with their values when there are roughly a dozen bars or fewer. Its reason is that axes and gridlines are for reading trends and not for reading exact values, so a reader who wants the precise figure needs it written on the bar. The cutoff is approximate, since the skill's wording is "roughly a dozen or fewer". Like the other items the skill groups under "Judgement, not flags", this is a default of good charts that Claude can depart from when the data argues for it.